# Editing pass: correcting an internal wiki draft on ZDR for Claude via Amazon Bedrock

The draft describes how our company offers zero data retention (ZDR) to end customers, the customers whose requests we run on Claude through Amazon Bedrock. Four sentences need replacing.

**Draft:** "Any company can pass ZDR on to its customers for any Claude model."
**Revised:** "Some companies can offer ZDR to end customers, on certain models. It is offered to eligible end customers whose requests run on models that require data retention. In promptable offerings, the company must accept terms and check which end customers are eligible."

**Draft:** "AWS accounts linked in the Verification Portal are already opted in."
**Revised:** "An AWS account without ZDR starts at **Request access in AWS**, linked or not. AWS might have turned on ZDR for some accounts, and our Anthropic account team can say which. Those need no opt-in. We check which end customers are eligible, move all other traffic to an account without ZDR, and proceed to **Check the models and set the retention mode**."

**Draft:** "ZDR is active once our admin accepts, so the account team can be told afterward."
**Revised:** "On Bedrock, as on every cloud platform, we contact the Anthropic account team before accepting, because they might need to set up access. We don't assume ZDR is on until they confirm it."

**Draft:** "Anthropic gave us a later date for one model, so everything can wait until then."
**Revised:** "The later date moves the setup deadline for that model alone, and we might need to accept the terms before it. For the other covered models, setup must be complete before we offer ZDR to an end customer."